Mei, a data engineer, exports her Amazon Bedrock service tier in the terminal and then starts several Claude Code background sessions from it. She later finds that those sessions never picked up the tier, the setting that trades cost against latency.

Background sessions started from a terminal receive an exported `ANTHROPIC_BEDROCK_SERVICE_TIER` only when the shell that started Claude Code's supervisor exported it. An export in some other shell doesn't reach them. To cover these sessions, Mei puts the variable in the `env` block of her Claude Code settings:

```json
{
  "env": {
    "ANTHROPIC_BEDROCK_SERVICE_TIER": "flex"
  }
}
```

The accepted values are `default`, `flex`, and `priority`, with availability varying by model and region. The tier applies to Invoke API requests and has no effect on the Mantle endpoint or through a Claude apps gateway.